Planning an overnight run on a subscription, a mathematics lecturer asks why later rounds seem likely to be heavier than the first ones. The `/math-proof:siege` skill in the math-proof plugin escalates from round ESC_ROUND on if no complete proof or disproof of the goal is in hand. Under its Escalation rule, the workers answering questions, which the brief calls "engines", have a much larger thinking budget than those of the opening rounds, and a wave may hold up to `{CAP}` queries. The judge that writes the queries is told to use most of that cap and to spend it on the missing statement, the one unproved step of its chain to the goal, stated in full. Surveys and breadth for its own sake are ruled out. The plugin's README advises checking `/usage` before starting on a subscription.